When a request to the beta Claude Tag API collides with a Bundle Domain in the same Bundle that already has the same values for both `match` and `action`, the API responds with status 409. The error points to the conflicting Bundle Domain: `domain_id` in the details is its identifier, and such identifiers begin with `apr_`. The code for this conflict is `domain_already_exists`.